Later conversations with Claude may be personalized using answers a person gave in a research interview, and those answers may be stored in the person's Memory in Claude. This depends on the person having enabled Memory, and it follows the choices they make while the interview is under way. The interviews come from Anthropic Interviewer, Anthropic's survey tool on its consumer Claude products, for sessions finished on September 29, 2026 or later.